**`token_provider` equivalents across languages?**

*Have a Python example. Need the TypeScript and Java spellings for Claude Models on Google Cloud (Anthropic managed). A full list would be handy.*

The token provider is the function or token source from which the SDK client gets its Google access token. You set it when you create the client, under these names:

| SDK | Option |
| --- | --- |
| Python | `token_provider` |
| TypeScript | `bearerTokenProvider` |
| Java | `.bearerTokenSupplier()` |
| Go | `TokenSource` |
| PHP | `tokenProvider` |
| C# | `GoogleCloudClientOptions.TokenProvider` |
| Rust | `Auth::token_provider()` |

TypeScript and Java both start with "bearerToken" but end differently: Provider for one, Supplier for the other. Whichever language you use, the client checks this option before any other credential.